**I have an agent ID, an environment ID and a Markdown rubric. How do I wire them together in the Python SDK so Claude Managed Agents builds a financial model and grades it?**

It takes two beta calls: create a session, then send a `user.define_outcome` event, which states the task and the rubric the grader scores against.

```python
session = client.beta.sessions.create(
    agent=AGENT_ID,
    environment_id=ENVIRONMENT_ID,
    async_tools={"type": "enabled"},
    title="Financial analysis on Costco",
)

client.beta.sessions.events.send(
    session_id=session.id,
    events=[
        {
            "type": "user.define_outcome",
            "description": "Build a DCF model for Costco in .xlsx",
            "rubric": {"type": "text", "content": RUBRIC_MD},
            "max_iterations": 5,
        }
    ],
)
```

`RUBRIC_MD` is your rubric as a string. The `max_iterations` value of 5 raises the limit from its default of 3. Work begins as soon as the event arrives, so no `user.message` follows it.